# Troubleshooting: "Anthropic request failed" in the Rust MCP Client

**Applies to:** the chatbot built in the Rust version of the Model Context Protocol (MCP) tutorial "Build an MCP client".

**Symptom.** After a query, the terminal shows a line beginning with `Error:` that mentions `Anthropic request failed`, and the prompt returns.

**Why the client keeps running.** The interactive loop, `chat_loop`, prints errors from `process_query` and carries on:

```rust
Err(err) => println!("\nError: {:#}", err),
```

The `{:#}` format writes the entire `anyhow` context chain on a single line, so read that line to its end.

**Case 1: the send failed.** In `request_model`, the method that calls the Messages API, the chain `.post(url).header("x-api-key", api_key).header("anthropic-version", ANTHROPIC_VERSION).json(&request).send().await` ends with `.context("Anthropic request failed")?`. When sending fails, that message appears together with the underlying cause.

**Case 2: a non-success status came back.** The method reads both the status and the body text, then stops with an error that contains both:

```rust
if !status.is_success() {
    bail!("Anthropic request failed with {status}: {body}");
}
```

The word `with` followed by a status marks this case. The response body printed after the status is what the endpoint returned.

**Check the endpoint.** The `ANTHROPIC_BASE_URL` environment variable replaces the Anthropic API endpoint. It exists so the client can be aimed at a local stand-in. If it is still set from earlier testing, requests go to that address and not to the real API, so unset it to return to the default.